# Questions and answers on evidence in asset-comps analyses

These answers describe `asset-comps/references/04-writing-style.md`, a guide in Anthropic's GitHub repository anthropics/life-sciences that tells Claude how to write and cite asset-comps analyses.

**Which statements always need a citation?**
The guide names seven categories. They are quantitative data such as patient numbers and efficacy metrics; clinical endpoints and results, including response rates, mean changes and p-values; development status; publicly reported sales and market share; dates and timelines; patent numbers and expiry dates; and safety data, which covers adverse event rates, discontinuation rates and black box warnings.

**Where are inline markdown links preferred over numbered references?**
Inline links are preferred for trial results and endpoints, for regulatory approvals and their dates, for competitive claims about stage, timing or efficacy, and for quantitative data that readers may want to verify immediately.

**What happens when two sources give different figures?**
Both are cited, and the text explains which figure is used. In the guide's sample case, a press release reports 200 patients, ClinicalTrials.gov shows 180 enrolled, and the registry figure is used.

**Which file ranks the sources?**
The ranking comes from `00-research-standards.md`. The style guide follows that priority "so research and writing resolve conflicts the same way."

**How is all this checked before submission?**
A closing checklist confirms that conflicting sources are acknowledged and resolved, that URLs are specific and functional, and that each quantitative claim is cited to its specific source. It also confirms that each therapy in development has its stage and trial ID cited, that approval dates and timelines are all cited, and that endpoints and efficacy data link to trials or publications.